**Charts in Code sessions on macOS and Linux**

Code sessions in Claude Desktop on third-party (3P) have an additional way to show charts from version 19.28495.1: Claude can use the chart tool that belongs to Claude Code. It works on macOS and Linux devices and on macOS and Linux hosts reached over SSH, while Windows and WSL sessions don't get these charts. The tool has its own entry, distinct from `mcp__visualize__show_widget`, which turns off drawings in conversations. To switch off Claude Code's charts, list `mcp__easel__chart` in `disabledBuiltinTools`.